**Q: What role do I need to configure single sign-on for Claude?**

It depends on where you're setting it up. On a Claude Team or Enterprise plan, SSO setup requires the Owner or Primary Owner role. In a Claude Console organization, the required role is Admin. Note that the names differ between the two products: the Admin requirement belongs to Console, while Team and Enterprise ask for an Owner-level role. If you don't have permission to manage Claude, contact your organization's IT Administrator.